**Claude's error text in a federated agent access escalation**

The error text Claude reported belongs in any escalation of a Claude Tag federated agent access problem to your Anthropic account team. Include the HTTP status with it, and the connection's name where the error shows one. For example, when AWS refuses `AssumeRoleWithWebIdentity`, Claude reports `injection failed` with HTTP 502, so the report should carry both the text and the status. Federated agent access is the feature that connects a gateway, AWS role, Google Cloud identity, or authorization server. Never send a token itself.